Having set review files to last the maximum 9,999 days, a developer at an audiobook-narration tool tells a teammate that the summaries in their AWS bucket can wait until next quarter.

Summaries follow a shorter clock. In customer-owned storage on Amazon S3, part of Enterprise Frontier Safeguards (beta), `ReviewExpiryDays` (`review_expiry_days` in Terraform) sets how many days Safety Case files and team responses last. A summary, though, expires after 28 days if that is sooner than the configured number. At 9,999 days, or at the 2,555-day default, the 28-day limit applies.

The window afterward is short too. A summary that has expired, been replaced, or been deleted stays as an earlier version for at most 3 days, while other files stay for the configured number of days again. The teammate should read summaries within 28 days.